A prompt of 512 tokens is long enough to be cached on twelve Claude models: Haiku 5.5; Sonnet 5.5 and 5.6; Opus 5, 5.5 and 5.6; Mythos 5, 5.1 and 5.2; and Fable 5, 5.1 and 5.2. The threshold applies wherever the model is offered on the Claude API, Claude in Microsoft Foundry, Claude Platform on AWS or Claude Models on Google Cloud (Google managed). It is the lowest tier of prompt caching's per-model minimum cacheable prompt length.